**Our team tracks its work in Nulab's Backlog. Is there a way to handle that from a Claude chat instead of switching tabs all day?**

Yes, the Claude marketplace lists a plugin called Backlog MCP Server for this purpose. It connects Claude to Nulab's Backlog, the project management, issue tracking and Git/SVN platform. The listing names five areas that you can manage directly from your conversations with Claude: projects, issues, comments, wikis and version-control activity. So the plugin covers the tracking side of Backlog, such as issues and the comments on them, along with wiki content and version-control activity, all from within the conversation.